**Q: Can someone show working Python for resuming once?**

This uses Resumable Messages, a Claude API beta, with the Python SDK. Read the resumption token only for the `max_tokens`, `server_timeout` and `pause_turn` stop types, confirm it is `available`, and append `content` only when it has blocks.

```python
import anthropic

client = anthropic.Anthropic()
messages = [{"role": "user", "content": "Write a 20,000-word guide to SQL indexes."}]

with client.beta.messages.stream(
    model="claude-opus-5-6",
    max_tokens=32768,
    messages=messages,
    resumption={"type": "enabled"},
    betas=["resumption-2026-10-08"],
) as stream:
    paused = stream.get_final_message()

resumption = None
if details := paused.stop_details:
    match details.type:
        case "max_tokens" | "server_timeout" | "pause_turn":
            resumption = details.resumption

if resumption and resumption.type == "available":
    if paused.content:
        messages.append({"role": "assistant", "content": paused.content})

    with client.beta.messages.stream(
        model="claude-opus-5-6",
        max_tokens=32768,
        messages=messages,
        resumption={"type": "enabled", "token": resumption.token},
        betas=["resumption-2026-10-08"],
    ) as stream:
        resumed = stream.get_final_message()
```

The second call repeats the first, beta header included, and adds the complete blocks and the token.